Editors at a trade magazine use an in-house tool to question an uploaded earnings report, and they keep asking for answers that cite the report. The developer has also been typing the report's name into the question text so that the document has a label.

Both needs have a field on the `document` content block, the block that references a Claude Files API file inside a Messages API request. `"title"` names the document, and `"citations": {"enabled": True}` enables citations. In Python:

```python
{
    "type": "document",
    "source": {"type": "file", "file_id": uploaded.id},
    "title": "Q4 Report",
    "citations": {"enabled": True},
}
```

Here `uploaded` is the object returned by `client.files.upload()`. Each of the two fields is optional, so the block works with `type` and `source` alone. The developer moves the name into `"title"` and turns citations on for the editors.